Digits is a plugin listed in the Claude plugin marketplace, at claude.com/marketplace/plugins/digits. Its stated purpose is tracking and analyzing finances, and the listing's tagline reads "Track and analyze your finances with Digits". The plugin works by turning the financials that a user keeps in Digits into a live data feed for Claude, so that Claude can draw on that financial data.